A running coach's app has an agent build training-plan documents. The developer can see the finished plan in a list of the session's files, but a request to `GET /v1/files/{id}` brings back information about the file and not the plan. That path is the metadata operation of the Files API. Content comes from the Download operation, which retrieves files a Managed Agents session wrote to `/mnt/session/outputs/`.

Download adds a segment to the path: `GET /v1/files/{id}/content`. The TypeScript SDK method takes the file ID and returns a `Response`:

```ts
const response = await client.beta.files.download(id);
```

The app reads the plan from that `Response` and delivers it to the runner. To find the `id`, it lists the session's outputs with `client.beta.files.list({ scope_id, betas: ["managed-agents-2026-04-01"] })`, where `scope_id` restricts results to that session's output files.